`prefix_binding_mismatch` comes from the prefix check in Claude's preserved thinking, which tests whether the conversation before a replayed thinking block is unchanged. It is the only binding mismatch that counts as a finding about the harness, the code that builds the requests. Its sibling, `model_binding_mismatch`, comes from the separate model check, which asks whether the current model reads blocks from the model that produced them. After a model switch those entries are expected and unbilled.